Lena, an Admin on Claude Enterprise, ran a test analysis on the wrong team and wants it gone for good. She opens its menu and isn't sure how to remove it.

Admins can delete any Claude smart report, the analysis of how a team uses Claude, and deletion goes through archiving first:

1. Go to **Analytics > Smart reports** (claude.ai/analytics/insights).
2. Click the three-dot menu for the report.
3. Select "Archive."
4. Toggle on "Show archived" at the top of the page.
5. Click the three-dot menu for the report again.
6. Select "Delete."
7. Click "Delete report."

Archiving is only the first stage, so if Lena stops after step 3 she hasn't deleted the report. The "Show archived" toggle is how she gets back to it, and the final "Delete report" click finishes the job.